Listing a Claude Managed Agents session's outputs shows which files exist, but reading a report or spreadsheet that the agent left in `/mnt/session/outputs/` takes one more step: fetching the content by file ID. In the TypeScript SDK that step gives back a `Response`, and the call is `client.beta.files.download(id)`. An HTTP client makes the same request as `GET /v1/files/{id}/content`. This is the Download operation of the Files API.